An organization might reach Claude directly through the Claude API, through Claude Platform on AWS, or through Claude Models on Google Cloud (Anthropic managed). On each of these it can keep an agent's tool execution in its own infrastructure, with any model available in Managed Agents. The feature that allows this is self-hosted sandboxes, offered in beta through the Managed Agents API. Google Cloud users should plan for one extra job: writing the worker that serves the environment's queue themselves.